For organization webhooks (beta), the Default Workspace determines whether customer-managed encryption keys (CMEK) apply on Claude Platform. If that workspace uses a key, three fields of each endpoint are encrypted with it: the name, the description, and the signing secret. All remaining fields, including the endpoint URL and the event types, are encrypted with Anthropic's key.